A newsroom's fact-checking tool logs how many input tokens it transmits, including those served from the prompt cache. Its developer adds these up to guess how much of Claude's token allowance a story has consumed, and the guess does not match what Claude is tracking.

For a task budget, the advisory allowance set with `task_budget` in `output_config`, neither cumulative payload nor prompt-cached input measures spending. Anthropic's three-request example shows the gap. The client transmitted about 20,820 input tokens, sending the user message three times and the first assistant message twice. Each message was counted once, and 19,000 of the 100,000-token budget was spent.

The better estimate is generated tokens plus content Claude had not yet seen. No response field reports the remainder, because only the model sees the countdown. Task budgets are in beta (`task-budgets-2026-03-13`) on models including `claude-sonnet-5-6`.